A museum's visitor-help agent has a stored note with last year's opening hours. Yusuf, the developer, knows that note's ID and wants to read it, correct it, or remove it using Python.

The Anthropic Python SDK handles a single beta memory, an entry nested under a memory store, through `client.beta.memory_stores.memories`. Three methods share the signature `(memory_id, *, memory_store_id, **params)`, so `memory_store_id` is keyword-only and has to be passed by name:

```python
memories = client.beta.memory_stores.memories
memories.retrieve(memory_id, memory_store_id=memory_store_id, **params)
memories.update(memory_id, memory_store_id=memory_store_id, **params)
memories.delete(memory_id, memory_store_id=memory_store_id, **params)
```

All three address /v1/memory_stores/{memory_store_id}/memories/{memory_id}: `retrieve` with GET, `update` with POST and `delete` with DELETE. Reading and updating return a `BetaManagedAgentsMemory`, while deleting returns a `BetaManagedAgentsDeletedMemory`. For the opening hours, Yusuf calls `update`.